**Glossary: terms for referencing an agent in Claude Managed Agents**

An *agent* is a stored, versioned configuration (model, system prompt, tools, MCP servers, skills), and a *session* is one stateful interaction with it. The terms below describe the `agent` parameter of `client.beta.sessions.create()` in the Python SDK.

**String shorthand.** Writing `agent=agent.id` runs the session on the agent's latest version.

**Pinned reference.** An object of type `agent` names one exact version, given as an integer:

```python
session = client.beta.sessions.create(
    agent={"type": "agent", "id": agent.id, "version": agent.version},
    environment_id=environment_id,
)
```

**`agent_with_overrides`.** This is the third form. It changes parts of the configuration for a single session, which suits trying another model or granting an extra tool when the agent should not gain a new version. The object holds `"type": "agent_with_overrides"`, the agent's `id`, an optional `version` (latest when absent), and any mix of `model`, `system`, `tools`, `mcp_servers` and `skills`.

**Inherit.** A field left out of the override object takes its value from the referenced agent version.

**Clear.** A field sent as `null` (`None` in Python), or as `[]` for a list, is emptied for the session. Only `system` and `skills` can be cleared without exception. The `model` field can never be cleared, and clearing `tools` or `mcp_servers` can return 400, depending on what the session's effective `skills` and `tools` still contain.

**Replace.** A field sent with a value takes the place of the agent's value in full, with no merging. A `tools` override that lists one new tool leaves the session with that one tool, so the list must contain every tool the session should have.